# Troubleshooting: something is missing after a memory import into Claude

**Applies to:** Claude's new memory experience (the improved version of memory from chats), on the web and in Claude Desktop.

**Symptom.** You pasted text from another AI provider, clicked "Add to memory," and some of what you imported does not appear among Claude's memory entries.

**Check what was stored.** Updated memory appears shortly after an import completes. The "See what Claude learned about you" button begins a new chat with the prompt "I updated my memory. What did you learn about me?" To see the memory exactly as Claude sees it, open **Settings > Your Claude** and select "Manage" next to **Your memory**, or open **Settings > Memory** in the older Settings layout. You can also ask in a chat: "Write out your memories of me verbatim, exactly as they appear in your memory."

**Possible cause 1: the detail is not about work.** Claude's memory concentrates on work-related topics by design, to make Claude more effective as a collaborator. Imported personal details with no link to work may therefore not be retained.

**Possible cause 2: the import is experimental.** Memory imports are still in active development. Claude extracts key information from the pasted text, and it may not always succeed in incorporating imported memories.

**Fix.** Add the missing information directly. Go to **Settings > Your Claude** and select "Manage" next to **Your memory** (**Settings > Memory** in the older layout), then enter it in the "Tell Claude what to change or remove" box. Asking Claude in chat to add the information also works.